**Troubleshooting: each deploy adds another skill in the Claude Skills API**

*What you see.* A pipeline publishes a custom skill on every merge, and the list of skills gets longer each time. The team expected one skill that gains versions.

*Why it happens.* The Skills API is organized in two levels. Skills are at `/v1/skills`, each skill's versions are at `/v1/skills/{skill_id}/versions`, and both levels have create, list, get and delete operations. The pipeline posts to the upper level. `POST /v1/skills` is CreateSkill and makes a new skill, whereas a new version of an existing skill comes from CreateVersion.

*How to confirm it.* The four `GET` endpoints are enough. ListSkills (`/v1/skills`) shows the extra skills, and GetSkill (`/v1/skills/{skill_id}`) gives the details of each. ListVersions (`/v1/skills/{skill_id}/versions`) shows which versions the original skill has, and GetVersion (`/v1/skills/{skill_id}/versions/{version}`) fetches a particular one.

*The fix.* Store the original skill's ID in the pipeline and publish to its versions path:

```
POST /v1/skills/skill_abc123/versions
```

*Cleaning up.* Match the deletion to the level of the mistake. The extra skills are removed with DeleteSkill, `DELETE /v1/skills/{skill_id}`. If the pipeline later publishes a bad version of the right skill, use DeleteVersion instead:

```
DELETE /v1/skills/skill_abc123/versions/{version}
```

None of these calls needs a beta header, because the Skills API is out of beta. They do need an API key and `anthropic-version`.